**Can I work out Scribe request bodies from Zoom's blog posts? They're official, after all.**

That is not advised. The Samples Validation reference in the Scribe skill of the Zoom plugin for Claude treats the posts `introducing-zoom-ai-services` and `voice-insights-modernize-customer-support-with-scribe` as useful for scenario framing, but not as authoritative API surface documentation. It says to keep endpoint and request-shape decisions anchored to the AI Services docs and the API Hub inventory rather than to the blog wording. In its list of validation material, those are the docs pages under `docs/ai-services/` and the AI Services OpenAPI inventory at `api-hub/ai-services/methods/endpoints.json`.